**Q: In Claude Desktop on 3P, Dana belongs to both our Engineering and Security groups, and each group's policy has a model list. I assumed she'd see everything from both. Is that how it works?**

It isn't. In Claude Desktop on 3P (Claude Desktop on a third-party cloud provider), lists from different policies aren't combined. A user in several groups gets the model list from the highest-ranked of their policies that sets one.

If Security's policy ranks above Engineering's and sets a list, Dana gets only the Security list. If her highest-ranked policy sets no list, the next one down that does set a list applies. This list only controls what she can pick in the app; hard limits belong at the cloud provider.